**Two of our services hit the same Skills endpoint and get differently shaped JSON back. How is that possible?**

Compare their headers. One is most likely sending `anthropic-beta: skills-2025-10-02` and the other isn't. The Claude Skills API is out of beta and needs no beta header, but the header still decides the response shape. Requests that include it keep working and return the beta shapes, while requests without it return the current shapes.

Migration is optional, so the older service keeps working until you change it. The header can also come from the SDK: earlier releases send it from `client.beta.skills` (Python naming) even when you pass no beta names. Calling `client.skills` instead avoids that.